An administrator who wants to control Claude Desktop's response when the sandbox fails to start on an SSH host can pick one of two values, `warn` or `refuse`. The setting that holds this choice arrived as a Beta enum in the 2026-11-19 release, version 6.28899.2. In a local JSON file or a configuration served through Bootstrap, it lives inside the `codeSurface` object, as in this example:

```json
{
  "codeSurface": {
    "sshHostSandboxUnavailable": "refuse"
  }
}
```

Its MDM key name, for plist or registry deployment, is `sshHostSandboxUnavailable`.